An autonomous agent partway through a task may need more guidance, or may be heading somewhere the developer does not want. There is no need to wait for the run to finish. Further user messages, sent as events during the run, guide the agent, and an interruption lets the application redirect it. Claude Managed Agents, in beta, offers these controls on running sessions as its steer or interrupt step.